**Bash commands with very long variable expansions in Claude Code**

Bash commands that Claude Code runs came under a new rule in version 2.1.327 (November 17, 2026). A command whose variables expand to very long text was denied from that release on. The denial came with a message giving two ways forward: use shorter values in the variables, or put the content in a file.